# How to add a plugin to a Claude Tag Bundle

A Bundle supplies plugins to Claude Tag sessions. These steps use the Claude Tag API, available in beta to Claude Enterprise organizations with the header `experimental-claude-tag-2026-10-21`.

1. **Find the plugin ID.** The Plugins API lists your organization's plugin IDs and paginates its results. Organizations with HIPAA readiness enabled can't use the Plugins API.

2. **Read the Bundle.** Get Bundle Plugins returns every entry in one unpaginated response, in `plugin_ids`. SDK spellings differ: `pluginIds` in Java, `PluginIds` in C#, `pluginIDs` in PHP and `PluginIDs` in Go.

3. **Keep existing entries.** Presence in the list doesn't mean a plugin loads. You may see plugins later hidden from members; plugins that stopped loading after deletion, content scanning or the hiding of their marketplace; and values stored through claude.ai that aren't plugin IDs. All of these can be returned as they are.

4. **Send the complete list.** Update Bundle Plugins takes a body with `plugin_ids` alone, and any extra field yields `400`. The values below are placeholders:

```json
{"plugin_ids": ["<held-1>", "<held-2>", "<new-1>"]}
```

A list replaces the stored one and repeats are ignored. An empty list or `null` clears it, and omitting the field leaves it alone.

5. **Expect a fixed order.** Retained plugins hold their positions. New ones come after them, in the sequence you sent.

6. **Check in a new session.** The updated list applies to sessions started after the update. One already running won't gain the added plugin, and it might retain one you removed.